# Worked example: from account brief to proposal with Claude

Anthropic's Claude for sales page says Claude returns account briefs, proposal decks in the team's template, and Friday forecasts ready for review, with citations linked to sources. A sample brief on that page, for an account named Lakeshore Industrial Group, shows the first of these.

**Step 1: research.** A seller asks Claude to research an account across the web, filings, news and the CRM. Claude delivers a one-page brief or a full account plan in the team's format, ready before the first call, and links every fact to where it came from.

The Lakeshore sample, dated September 1, 2026, has five parts: Snapshot, What changed in the last 90 days, Where we stand, Opportunities and risks, and Next steps. Its citations show the mix of inputs. The revenue line, FY2025 revenue of $3.2B with Automation growing fastest at +14%, cites "10-K, p. 38". An expansion opportunity of 600 Automation seats, about $310K at Stage 3, cites "CRM · Opp #4482".

**Step 2: the deck.** Claude for PowerPoint takes the account brief, the Gong transcript and the team's pricing, and builds the proposal in the team's template.

**Step 3: the RFP.** For a request for proposal, Claude for Word drafts the response from the team's answer library. Tracked changes are there for review.

**The Microsoft side.** Anthropic says Claude for Microsoft 365 produces decks with editable charts, RFP responses with tracked changes, and quota and comp models with real formulas, all without leaving Microsoft Office 365. Context carries across the apps and Outlook threads.